**Asking for the old tunnel credential to be retired**

An engineer who runs an MCP tunnel stack for a Claude Enterprise organization finishes moving each install to a fresh connect token and wants the previous one shut off. That last action belongs to someone else: the engineer asks an Owner or Primary Owner to revoke the token in claude.ai. Timing matters. Any install still running on the previous token would disconnect once it is revoked, so the engineer sends the request only after no install, Helm or Docker Compose, still uses it.